A journalist in Omaha is writing about chatbots and asks whether her state has passed anything on telling users they are talking to a machine. One starting point is the AI Governance Currency Watch, a reference file in Anthropic's AI Governance plugin in the anthropics/claude-for-legal repository, which tracks US state AI laws with status as of May 2026.

According to the file, Nebraska's LB 525, the Conversational AI Safety Act, was signed on April 14, 2026. It covers disclosure to minors and a chatbot-is-not-human disclosure. The entry gives the signing date but no effective date, and the file tells readers to verify any date or obligation against a current source. For this law it names the Nebraska Legislature, so that is where she should check the current status.